**`"oversized_image": "error"` and resolution tiers**

The `"oversized_image": "error"` setting in an image block's `transformations` field is evaluated against the limits of every model a Claude Messages API request names. The outcome for one image can thus vary by tier. A standard-tier model rejects a marked 1920×1080 image and reports 1456×819 as the target, whereas the high-resolution tier has room for it. An image marked this way is never served resized, and that holds in every mode of the server-side fallback beta.